`auto_raise.reverts_to.amount` is a nested block of the `anthropic_beta_spend_limit` resource in the public-beta Anthropic Terraform provider. It holds one read-only attribute, a String also named `amount`, giving the per-user limit a Claude Enterprise member had before an automatic raise, which is the increase set when the member's spend-limit increase request is approved automatically. The value is a non-negative integer decimal string, expressed in the minor unit of the limit's `currency`, the ISO 4217 code of the organization's billing currency.